The Planday integration for Claude (early access) respects the user's existing Planday permissions in every action, according to its marketplace listing. Managers access only manager-level data, and employees see only their own information. The listing puts the general rule this way: "No data is surfaced that would not normally be available to you inside the Planday app."